**Before and after: comparisons from CircleCI's work with Claude**

Anthropic's case study of CircleCI, the CI/CD platform company behind the maintenance agent Chunk, contrasts earlier conditions with later ones in several places.

**Building an agent.** Michael Webster, Principal Engineer at CircleCI, said: "We could not have built Chunk without the Claude Agent SDK." His comparison was with three years earlier, when, in his words, "the amount of work to support all the language variations, framework integrations, and toolchain connections would have been prohibitive." He added that Claude let CircleCI bring Chunk to market faster than it otherwise would have.

**Delivering an internal tool.** One CircleCI team built an AI-powered review system for pull requests (PRs). It scans for code issues, analyzes downstream SQL dependencies, flags query optimizations and produces impact summaries. A project of that kind would previously have needed multiple quarters. This one deployed in weeks.

**Waiting for analysis.** For one large enterprise customer, analysis used to take 14 hours, which meant waiting until the next morning to know whether a change was safe. The time dropped to 18 minutes.

**Waiting for tests.** Smarter Testing, CircleCI's predictive test selection feature, limits a run to tests that are new or impacted. It cut time-to-feedback by an average of 75% and by as much as 97%.

These comparisons differ in kind. The first is Webster's own judgment, the second concerns one internal CircleCI project, the third describes a single customer, and the fourth applies to customers who use Smarter Testing.